**What's special about starting from Claude Opus 5.6, as opposed to 5.5, when the target is Claude Fable 5.2?**

Four areas need planning first:

1. **Model switches:** Claude Fable 5.2 can't read Claude Opus 5.6's thinking blocks, and the API drops them without an error.
2. **Fallback models:** a fallback naming `claude-opus-5-5` must become one of Claude Fable 5.2's permitted targets.
3. **Structured outputs:** schema complexity limits are lower, for example 20 strict tools instead of 256.
4. **Prefix checks:** code that passes this check for edits to earlier turns on Claude Opus 5.6 needs no retest.

With those handled, follow the Claude Opus 5.5 steps and treat `claude-opus-5-6` as the ID being replaced. Most of those steps fit because Claude Opus 5.6 has the same prices, rate limits and default effort as Claude Opus 5.5.